Rafael, an intern at a logistics startup, assumes that the function request is the first item in `response.content`. His Python script fails because that item turns out to be text.

A Claude API response that requests a tool can place a text block before the `tool_use` block, which is the block describing the call. The Claude Cookbook's customer service agent recipe (April 3, 2024), with its model set to `claude-opus-5-5`, shows that order in its sample output and selects the block by type:

```python
tool_use = next(block for block in response.content if block.type == "tool_use")
tool_name = tool_use.name
tool_input = tool_use.input
```

The block supplies `name`, `input` and `id`. An ID looks like `toolu_019F9JHokMkJ1dHw5BEh28sA`, and the recipe reads `tool_use.id` when returning the result. Rafael should note one limit: `next(...)` picks only the first `tool_use` block in the response.